Finding out which trades caused a limit breach is a step that follows detection. A deterministic program, which returns the same result whenever it gets the same data, raises the flag; Claude then investigates and explains the trades responsible. A limit breach is one example of the problems such a program may flag. This division of work is set out in "The AI investment firm," a guide published by Anthropic.